**Q: Just checking my retry logic. The sandbox didn't come up on my session with an `s3_mount` resource. My understanding is that the messages I passed at creation are still there and I shouldn't resend them. Correct?**

Correct. In a Claude Managed Agents session on Amazon Bedrock (beta) that has an `s3_mount` or `s3_object` resource, messages the session accepted in `initial_events` (the events supplied with the Create Session request) are kept if the sandbox does not start. Do not send them again. The session itself also exists in this case, because the create request does not wait for the sandbox. To learn why the sandbox failed, read the session's `session.error` events, which report causes such as a failed mount or copy.